**Q: I've used the email-agent demo for a while. When an action forwards a message with AI notes added, the original gets tagged afterwards, doesn't it?**

Yes. In the email-forwarding-with-enhancement pattern of the action-creator skill (Anthropic's claude-agent-sdk-demos repository), labeling the original is the last step. The handler gets the email and runs an AI analysis with `context.callAgent`. It then sends a forward whose subject is prefixed with the priority in brackets and whose body holds the analysis followed by the original email. After sending, it applies the label "FORWARDED".

```typescript
const email = await context.emailAPI.getEmailById(emailId);
const analysis = await context.callAgent({ /* analyze */ });
await context.sendEmail({
  to: "team@company.com",
  subject: `[${priority}] ${email.subject}`,
  body: `AI Analysis:\n${analysis}\n\nOriginal:\n${email.body}`
});
await context.addLabel(emailId, "FORWARDED");
```